**What stays funded when a latency experiment budget shrinks**

The numbers reported at the end of a Claude API latency comparison come from re-running the chosen results afresh, so funds for that step are set aside early. Enough is kept for one new full eval pass and for two rounds in which every retained change is taken out once. Other stages get trimmed first. In a measured latency search, which weighs many changes against an eval, this amount is the hold-back for the final re-run.